**The `kubectl delete` command for failed tunnel setup syncs**

This `kubectl delete` command clears what a failed Argo CD setup sync of a Claude Enterprise MCP tunnel left in the cluster:

```bash
kubectl delete job,sa,role,rolebinding,netpol -n mcp-tunnel \
  --field-selector metadata.name=mcp-tunnel-setup
```

It removes the setup Job together with its log, so correct the logged error beforehand. For any object that stays, remove the `argocd.argoproj.io/hook-finalizer` finalizer, for example with `kubectl edit`. Substitute your install name for `mcp-tunnel` if it differs.